**`sandbox_egress_restricted`**

`sandbox_egress_restricted` is an error code that the Claude API's beta Remove RBAC Group Member endpoint can return, and its HTTP status is 403. The code is delivered in the response body as the value of `error.details.error_code`. Remove RBAC Group Member is `DELETE /v1/organizations/rbac_groups/{rbac_group_id}/members/{user_id}`, the call that removes a User from an RBAC Group. It is available to Claude Enterprise organizations only, and it cannot modify groups provisioned by an identity provider (source type `"scim"`).